After moving code to a new repository, a game studio's build engineer needs his nightly review agent to work from the new location and to drop a vault that it no longer uses.

Both changes go through the Update Deployment endpoint of Claude Managed Agents (`POST /v1/deployments/{deployment_id}`, beta header `managed-agents-2026-04-01`), which edits a deployment, a configured agent instance. The `resources` array lists session resources, which can be GitHub repositories, files or memory stores, up to 500. The `vault_ids` array lists vault IDs, up to 50. Each is a full replacement, so he has to include every entry he intends to keep:

```json
{"vault_ids": ["vlt_011CZkZDLs7fYzm1hXNPeRjv"]}
```

An empty array or null clears either field entirely, and omitting a field leaves it unchanged.